The Claude Security plugin for Claude Code, which finds and verifies vulnerabilities and drafts patches, is in beta for all Claude Code users, according to Anthropic's changelog entry of Jul 22, 2026. It runs in three places where Claude Code is used: the terminal, the VS Code extension and the desktop app.